**How do I see everything the MCP tunnel Helm chart lets me set? I've been pasting a new `gateway:` block at the bottom of `values.yaml` for each tweak, and I figure Helm merges them.**

Run `helm show values` with the chart address that you install the Claude Enterprise MCP tunnel chart from, and it prints all of the values.

Helm does not merge repeated keys. When a key appears more than once in `values.yaml`, only its last block survives, and Helm gives you no warning that the earlier ones were dropped. Fold your tweaks into a single block:

```yaml
gateway:
  drainSeconds: 60
  config:
    log_level: info
```